**Exact text Voyage AI sticks on the front of a search question?**

It is `"Represent the query for retrieving supporting documents: "`, ending in a colon and a space. Voyage AI prepends that prompt whenever an embedding request has `input_type="query"`, the setting that marks the input as search text in a retrieval task such as RAG. The prefix is attached before the text is embedded.

In this Python call with the `voyageai` package:

```python
import voyageai

vo = voyageai.Client()
query_embd = vo.embed(
    ["Which trails are open in winter?"], model="voyage-4", input_type="query"
).embeddings[0]
```

the string that gets embedded is "Represent the query for retrieving supporting documents: Which trails are open in winter?" Texts marked `input_type="document"` receive a different prompt.